**`scheduledTasksEnabled` in Code sessions**

`scheduledTasksEnabled` is a Claude Desktop on 3P (third-party) configuration key for scheduled work. Setting it to `false` has these effects:

- No scheduled task starts in either tab of the app.
- Code hides its list of scheduled tasks, although tasks saved on the device stay listed until the user deletes them.
- Code sessions start without Claude Code's in-session scheduling tools, so the `/loop` command cannot schedule recurring work.